**Q: I use Claude daily and my conversations have become a scattered mess. Is there a feature for keeping things organized, or do I just live with it?**

You don't have to live with it. The feature to learn is Projects. In Claude, Projects can streamline your workflow by making your conversations more organized and more efficient.

Claude Academy has a resource devoted to this, called "Intro to Projects," and it appears among the "Start here" items. It teaches how Projects streamline your work with Claude. Projects are also among the topics in Claude 101, which teaches everyday use of Claude more broadly, but "Intro to Projects" is the one focused on your problem.